**Hey, our ticket summarizer has always been a plain call with no reasoning step and a snug output cap. Anything to double-check before swapping Claude Sonnet 4.6 for Claude Sonnet 5?**

Check two things: whether thinking runs, and whether the cap still fits. A request with no `thinking` field got no thinking on Claude Sonnet 4.6. Claude Sonnet 5 runs that identical request with adaptive thinking.

This matters for your cap because `max_tokens` is a hard limit on total output, meaning thinking and response text together. A value sized for the summary alone now has to cover both, so revisit it.

For workloads like yours that had thinking off, the recommendation is to try thinking on at a lower effort level, effort being the parameter that trades intelligence against token spend. To switch thinking off entirely, send `thinking: {type: "disabled"}`.